Customer churn, the loss of customers, "isn't treated equally in every scenario," said Eric Pace of Cox Communications in a Q&A that Anthropic published on June 25, 2026. For that reason Cox goes beyond the prediction a classic machine-learning model produces. Pace described extending the prediction so that it reflects situation and context, and then setting out every situation where the churn needs treatment. By his account, that top layer is what Claude contributes to the Cox customer-behavior project called The Cube.